**Next.js throws "window is not defined" with the Zoom UI Toolkit. Fix?**

Load the toolkit only on the client. For SSR (server-side rendering) or Next.js errors such as "window is not defined" with the Zoom Video SDK UI Toolkit for the web, the Zoom plugin's "Common Issues" troubleshooting page prescribes a dynamic import placed inside a client component. That way the UI Toolkit is loaded in the browser and never during rendering on the server.

The advice comes from the ui-toolkit skill of the Zoom plugin, a partner-built Claude plugin kept in the anthropics/knowledge-work-plugins repository on GitHub.